**Decision guide: choosing a skill in the Referent plugin for Claude**

The Referent plugin for law firms consists of one connector and four skills. The connector is also named Referent and connects to mcp.referent.law. The skills are billing-prep, matter-brief, matter-intake, and time-entry. This guide covers the three that handle opening a matter (a case or engagement for a client), catching up on one, and recording work; billing-prep handles the pre-bill that precedes an invoice.

**Is the client or the matter new?** Choose matter-intake, which runs new client and new matter intake in Referent. It performs a conflicts check, captures the parties, takes in the scope and fee terms, opens the matter, and prepares an engagement letter. The letter is prepared for the lawyer to sign.

**Does someone want to know what is happening on a matter?** That question calls for matter-brief. The skill brings the user up to speed on status, chronology, upcoming deadlines, recent documents and correspondence, open tasks, and financial position.

**Is there work to record?** Turn to time-entry, which captures billable time into Referent and writes client-ready narratives, the written descriptions that accompany time entries. It fits when a user wants to log time, bill hours, record what they worked on, or reconstruct a timesheet from the day's work.

A phrase such as "bill hours" points to time-entry, even though another skill has "billing" in its name.